"Re-simplify on model upgrades" is a pattern listed in the README of anthropics/cwc-long-running-agents: after each model release, comment out harness pieces one at a time and see what is still load-bearing. It matters especially for the agent-maintained handoff, the primitive in which the agent keeps its own progress notes and commits, following conventions in `CLAUDE.md`. The README calls that handoff the layer most sensitive to model capability, says that newer models drift less and self-scope better, and advises re-evaluating how much of `CLAUDE.md` is still needed after every release.